**Q: One of our External Storage entries hasn't been activated yet, and Terraform shows `setup_template_version` as null for it. I think that's expected. Is it?**

Yes, that is expected. In the Anthropic Terraform provider's `anthropic_beta_external_storages` data source, `setup_template_version` is a read-only string on each item. It gives the version of Anthropic's setup template whose IAM role names the storage was found to use at activation.

The attribute is null if no version was recorded. That applies to storage not yet activated, like yours, and also to storage that is not on S3. A null value therefore doesn't tell you by itself which case you are looking at.